An agent that writes surf forecasts needs exactly one outside service, a tide-data host. Its instructions say "contact no other sites," and the developer wants something firmer than a sentence in a prompt.

In Claude Managed Agents (beta, header `managed-agents-2026-04-01`), network reach is a setting on the environment. Set `networking.type` to `limited`, and put only the hosts the agent needs, here the tide-data host, in `allowed_hosts` (`allowedHosts` in Java and PHP, `AllowedHosts` in C# and Go).

Include `networking` in every environment create request, because a request that omits it might get `unrestricted`. Attached files, memory stores and GitHub repositories stay available to the agent whatever `allowed_hosts` contains. This setting covers cloud environments; with a self-hosted sandbox, the equivalent limits belong in your own firewall.